A support desk for a bike shop has saved chat histories from its OpenAI-based bot and wants to replay them against Claude to compare the next reply. The stored assistant turns are mixed: plain answers, order lookups through function calls, some refusals and a few audio references.

The OpenAI SDK compatibility layer, which lets OpenAI SDK code test the Claude API, handles `assistant` messages field by field. Content as a string or as `text` parts is fully supported, and so are `tool_calls` and `function_call`. The answers and order lookups therefore replay intact.

Three things are ignored: content parts whose type is `refusal`, the `refusal` field and the `audio` field. If an earlier refusal matters to the comparison, the developer can copy its wording into string content or a `text` part.